An end customer's user profile is meant to stay the same while you offer Enterprise Frontier Safeguards (EFS) to that end customer, one of your own customers. The guidance is that the profile shouldn't change. When you do need to change it, a limit on frequency applies: don't change it more than once in any 30-day period.